Monday's chart at a used-textbook marketplace is nearly flat: organization events stopped arriving on Friday afternoon. Nobody on the team remembers touching anything in Claude Console, and the developer wants a name and a time instead of guesses.

The Activity Feed, the Compliance API's record of who did what and when, holds both. Whenever the Compliance API is turned off or back on in Claude Console, the change is logged as this activity:

```
org_compliance_api_settings_updated
```

It shows who changed the setting and when. The disable is recorded as a deliberate exception, even though other activity goes unrecorded while the Compliance API is off. Access Transparency events are another exception.

An entry of this type from Friday afternoon would explain the flat chart. Ordinary activity missed over the weekend cannot be recovered, though recording resumes when the Compliance API is back on.